A detection engineer at an online marketplace has an agent that reads the logs well but cannot tell whether a flagged server runs payments or a forgotten test. Her analysts know the answer from memory.

Michael Moore of Anthropic addresses this in "Seven security projects for defenders to start now" (December 2026). Logs say what happened, he writes, but not whether it matters. He recommends giving agents read access to the context analysts carry in their heads: source code, asset inventory, service ownership, network topology, change records, and past incident reports.

That access comes with a warning, because the combination would be valuable to an attacker. Moore's safeguards are to give each agent its own identity, limit it to the sources it needs, and treat what it reads in logs as untrusted input. The engineer should grant read access only to the sources this agent needs, under its own identity.